**Managed settings can turn off a sandbox that Claude Desktop enabled**

Adding Claude Code managed settings can have two side effects for administrators. On Windows, users lose WSL sessions once a managed settings file is created, until the administrator allows them. Separately, Claude Code can discard the policy that Claude Desktop passes to it, which switches off the Bash sandbox when Desktop alone had enabled it. Review when that policy applies before making the change. The drop can occur unless the highest-priority managed source assigns `"merge"` to `parentSettingsBehavior`.